For nonprofits asking what follows chat in their use of Claude, Anthropic points to Projects, Skills and Connectors. It presents these three in a hands-on session, where they are demonstrated on real workflows from nonprofits. The session is offered as an on-demand webinar under the name "Claude for Nonprofits: Moving Your Workflow Beyond Chat."